**One session, event by event: a Zoom Video SDK for Web timeline**

This example follows an illustrative session in a web application built on the Zoom Video SDK for Web. The event names and triggers come from the event-handling guide in the partner-built Zoom plugin in Anthropic's knowledge-work-plugins repository; the order of happenings is only an example.

**Joining.** The connection state changes, so `connection-change` fires with the state `'Connected'`. This is the Session-category event, and the guide says always to handle it.

**First sound.** The browser blocks audio from playing automatically, and `auto-play-audio-failed` fires. The guide advises handling this event because browsers may block autoplay.

**A message arrives.** A participant types a greeting, and its receipt triggers `chat-on-message`.

**Recording begins.** The recording state changes, which fires `recording-change`.

**Captions flow.** Whenever transcription text is received, `caption-message` delivers it.

**A presentation.** One participant begins to share and `active-share-change` fires; the same event fires again when that share stops. Later the share settings are changed, which produces `share-privilege-change`. A user who is forced to stop sharing receives `passively-stop-share`. Those three events make up the Share category.

**The end.** The session closes and `connection-change` fires once more. The guide calls the event essential for detecting disconnects, and a handler like this one catches the case:

```javascript
client.on('connection-change', (payload) => {
  const { state, reason } = payload;
  if (state === 'Closed') {
    console.log('Disconnected from session', reason);
  }
});
```